The top-level directory of the current repository is excluded from worktree removal when [gone] branches (deleted on the remote, still local) are cleaned up by this script. It obtains a branch's worktree path with `git worktree list | grep "\\[$branch\\]" | awk '{print $1}'`, checks that the result is not empty, and compares it with the output of `git rev-parse --show-toplevel`. If the path exists and is different, it runs `git worktree remove --force "$worktree"`. The logic belongs to the `clean_gone` command in the commit-commands plugin of anthropics/claude-plugins-official.